Device-based Conditional Access policies, for example *Require compliant device*, look for a device identity claim in the token. A browser sign-in to the local Microsoft 365 connector in Claude Desktop on 3P is blocked by such policies unless the browser supplies that identity itself. Tokens do carry the claim when sign-in runs through the OS identity broker, which the connector uses on Windows and macOS when the device is prepared for it. Users recognize the brokered path by its system account picker; seeing the system browser instead is what happens when the broker is unavailable.